**Troubleshooting: 400 `invalid_request_error` about `thinking.type` on Claude Sonnet 5.6**

*Symptom.* After you change the model ID to `claude-sonnet-5-6`, Messages API calls fail with one of these messages:

```text
"thinking.type.disabled" is not supported for this model. Use "thinking.type.adaptive" and to minimize thinking, set "output_config.effort" to "low".
```

```text
"thinking.type.between_tools" is not supported for this model. Use "thinking.type.adaptive" and to minimize thinking, set "output_config.effort" to "low".
```

*Cause.* The request tries to turn thinking off. The first message comes from `"disabled"`, the off setting on models such as Claude Sonnet 5. The second comes from `"between_tools"`, the off setting on Claude Sonnet 5.5. Claude Sonnet 5.6 supports adaptive thinking alone, where the model decides when and how much to think. Swapping in a thinking budget won't help, since budgets are rejected too.

*Fix.*

1. Change the field to `thinking: {"type": "adaptive"}`, or delete it.
2. Begin with `low` effort. Claude Sonnet 5.6 then thinks less and may skip thinking for simpler requests, though it also does less checking of its work.
3. Increase `max_tokens` to leave room for thinking. The Java and PHP SDKs call it `maxTokens`; C# and Go call it `MaxTokens`.
4. Make your response code handle thinking blocks.

A failing Python call carried over from Claude Sonnet 5 has `max_tokens=4096`, `thinking={"type": "disabled"}`, and `output_config={"effort": "high"}`. Its repaired form looks like this:

```python
client = anthropic.Anthropic()

client.messages.create(
    model="claude-sonnet-5-6",
    max_tokens=20000,
    thinking={"type": "adaptive"},
    output_config={"effort": "low"},
    messages=[{"role": "user", "content": "..."}],
)
```